To compare assets, a maintenance manager gets one row per machine, labelled in the plant's own vocabulary as recorded in the `## Plant context` block. The row shows downtime minutes and failure count over one stated window, plus the mean time from down to running again (MTTR). It also gives the most common reason code and its share of events, the history coverage, and any theme that recurs in close-out notes when those notes support one. This is the row layout of the bad actor ranking in the Claude for Manufacturing plugin's breakdown-diagnosis skill.